Taking an inventory of vaults and their credentials on Claude Models on Google Cloud (Anthropic managed) is possible with read-only access, and the responses never contain a credential's secret fields. The inventory starts at `GET /v1/vaults`, authorized by `vaults.list`. It continues with `GET /v1/vaults/{vault_id}`, `GET /v1/vaults/{vault_id}/credentials` and `GET /v1/vaults/{vault_id}/credentials/{credential_id}`, which a separate permission, `vaults.get`, authorizes. The predefined Google Cloud IAM role `roles/claude.viewer` includes both.